The `invalid_scope` error points at the `scope` value of a request in signing in with Claude (a Beta Service), and the remedy depends on the cause. When the pushed authorization request (PAR) endpoint or the token endpoint returns it because the scope isn't allowed for the app, enable the scope on the app's **Permissions** tab or stop requesting it. When a refresh returns it because the person never approved the scope, omit `scope` or send only approved scopes.